**What to report when no top-tier cell passes**

Low effort failed on the highest tier in the grid, and so did every higher effort notch on that tier. For a Claude app whose owners hoped an upgrade would save money, the honest report is that the eval is as hard as, or harder than, what these models can handle, and that upgrading should be judged on quality. Hunting further for a cheaper configuration should stop. This verdict comes from the regime test, the role the top row plays in the model × effort staircase walk.